# Code review: a status pane for a Claude Code mod

The author wants a `/gallery` command in a Claude Code mod to open a pane with a bold title, a gray hint beneath it and a full-width blue bar. These are the two JavaScript handlers submitted, inside `register(on)`:

```javascript
on('command.run', { command: 'gallery' }, async ($) => {
  await $.ui.open({ id: 'gallery', focus: true, closeOnEscape: true })
  return {}
})

on('ui.render', { component: 'Pane' }, async ($, e, next) => {
  if (e.requestId !== 'gallery') return next(e)
  const { Box, Text } = $.ui.resolve(e)
  return Box({
    flexDirection: 'column',
    children: [
      Text({ bold: true, children: ['Status'] }),
      Text({ dimColor: true, children: ['Hint'] }),
      Text({ backgroundColor: 'blue', children: ['Ready'] }),
    ],
  })
})
```

**Opening the pane: approved.** The `command.run` handler is filtered to the `gallery` command, awaits `$.ui.open` with `id`, `focus` and `closeOnEscape`, and returns `{}`. That is the pattern for opening a pane when a command runs, and the `id` agrees with the `requestId` check in the render handler.

**Layout: approved.** Nesting the three `Text` elements in a `Box` with `flexDirection: 'column'` puts each on its own line, in the order listed.

**Gray hint: approved.** On `Text`, `dimColor: true` draws the string in gray, which is what the author asked for.

**Blue bar: does not meet the goal.** The `backgroundColor` prop on `Text` fills only as wide as the text. The blue will sit behind the word `Ready` and stop there, so the author should not expect a full-width bar from this line.